**Q: New here. How do I get Anthropic to start recording what happens in my organization?**

Turn on the Compliance API. In the Claude API, that is done with the beta Update Compliance Settings endpoint, `POST /v1/organizations/compliance_settings`, by setting the `state` body parameter to `enabled`:

```json
{
  "state": {
    "type": "enabled"
  }
}
```

This one change has two effects. It switches the Compliance API on, and it begins the capture of organization activity events, so a single request starts both. If `state` is already `enabled` when you send it, the request still succeeds and the settings stay as they were.